Wei has graded every test run of her CSV skill, with and without the skill loaded, and now has a pile of per-run files. Her team lead wants a single view of the round.

In the Agent Skills eval workflow, once every run in an iteration is graded, she computes summary statistics per configuration and saves them to `benchmark.json` alongside the eval directories, for example `csv-analyzer-workspace/iteration-1/benchmark.json`. Its `run_summary` gives `pass_rate`, `time_seconds` and `tokens` as a mean and standard deviation for `with_skill` and `without_skill`. The `delta` object holds the differences:

```json
{
  "run_summary": {
    "with_skill": {
      "pass_rate": { "mean": 0.83, "stddev": 0.06 },
      "time_seconds": { "mean": 45.0, "stddev": 12.0 },
      "tokens": { "mean": 3800, "stddev": 400 }
    },
    "without_skill": {
      "pass_rate": { "mean": 0.33, "stddev": 0.10 },
      "time_seconds": { "mean": 32.0, "stddev": 8.0 },
      "tokens": { "mean": 2100, "stddev": 300 }
    },
    "delta": {
      "pass_rate": 0.50,
      "time_seconds": 13.0,
      "tokens": 1700
    }
  }
}
```

The `stddev` values are only meaningful with multiple runs per eval.